**Postmortem: a reporting job gained a feature that its key couldn't serve**

*What happened.* Our nightly job reported usage for our Claude Enterprise organization with an Enterprise Admin API key that held `read:analytics` alone. We extended the job to list members. The usage calls kept working, and every member call came back as `403 Forbidden`.

*Diagnosis.* That status is how the platform answers when a key lacks a scope that the endpoint needs. The error message named the scopes that the endpoint accepts, which pointed us to `read:members`.

*The fix we couldn't make.* We first planned to edit the existing key. That isn't possible, because an Enterprise Admin API key can't receive a new scope after creation.

*The fix we made.* Our primary owner issued a replacement in claude.ai. On the API settings page (https://claude.ai/admin-settings/api-access, reached through **API** under **Organization settings**), she clicked **Create key** in the **Keys** section, typed a name, selected `read:analytics` and `read:members`, and clicked **Create**. The additional **Confirm and create key** click didn't apply, since it is required for keys with `delete:compliance_user_data`. She then copied the secret, which starts with `sk-ant-api01-`, into our secrets manager at once, as the full value is never shown a second time. We pointed the job at the new key, checked that its calls succeeded, and deleted the old key on the same settings page.

*Process change.* Anyone requesting a key now lists all of the scopes that the program will need before the key is created.